**Q: I'm sending the `computer-use-2025-11-24` beta header like always, yet Claude Mythos 5.2 on the Claude API gives `invalid_request_error`. Did the header get renamed?**

The problem is the tool that you declare. That header goes with the earlier `computer_20251124` tool, a combination that Claude Fable 5.1 accepts. Claude Mythos 5.2 and Claude Fable 5.2 return a 400 `invalid_request_error` for any request that declares `computer_20251124`, on every platform except Amazon Bedrock.

Migrate to the `computer_toolset_20260801` toolset, which is how both newer models support computer use. Claude Fable 5.1 accepts the toolset too, so the migrated integration's tool form is accepted by all three models.